Red, yellow and green ratings are comparable across a book of accounts when every customer success manager (CSM) scores health by the same rules. In Claude Cowork a team gets that consistency from one shared skill that carries the usage thresholds, the risk rules and the summary format. That skill is the Sales plugin's /pipeline-review, after one person has customized it and shared it with teammates.